**Claude Code's sec-default mod and its seat in the plugin chain**

A mod is a Claude Code plugin whose behaviour lives in a hooks module, and `sec-default` is one of the mods built into Claude Code. Function hooks give every plugin a say on every event, in chain order. The plugins a person installs sit in the user tier, beneath the organization's prepend tier and above its append tier. The purpose of `sec-default` is to keep what an organization sets, such as its classic hooks, managed settings and permission rules, out of the user tier's reach.

By default the CLI places the mod first in the prepend tier wherever hooks modules load in one of these situations:

- the machine has managed settings or a managed-mcp.json;
- the organization is a Team or Enterprise organization;
- the HIPAA mod is on, in which case `sec-default` sits right behind it.

That default gives way when managed settings define `prependPlugins`. The list is then the whole prepend tier, so the organization either names `sec-default@builtin` at the position it wants or leaves it out. In this example, where `acme-guard@acme-tools` is a made-up name, the organization's plugin comes first:

```json
"prependPlugins": ["acme-guard@acme-tools", "sec-default@builtin"]
```

The seat is what gives the mod its effect. Its one move that matters is `next.to`, used as `next.to(e, "append")` to continue an event past the user tier, and that move is refused outside a managed tier. Although `sec-default` is a plugin folder like any other, loading it with `--plugin-dir` produces a plugin that can only pass events along.